Support for the Files API, Claude Platform's feature for storing uploads under a `file_id`, depends on the platform and the API and not on the model. Seven platform-and-API combinations are listed, and each covers all models. The Claude API, Claude Platform on AWS, and Claude Models on Google Cloud (Anthropic managed) each have the Messages API and Managed Agents. Microsoft Foundry (hosted on Anthropic) has the Messages API alone. In a Messages request, the model must still support the given file type.